A product manager, Emeka, wants budget for a clickable catalog that shoppers would use inside AI chat tools. His director doubts that anyone wants more than text in a conversation and asks for evidence.

The proposal behind MCP Apps offers some. MCP Apps is the optional Model Context Protocol (MCP) extension that lets servers deliver interactive interfaces to host applications. SEP-1865, created 2025-11-21, noted that OpenAI's Apps SDK launched in November 2025 and lets developers build rich, interactive applications inside ChatGPT using MCP as its backbone. It cited the Apps SDK as further validating the demand for rich UI experiences within conversational AI interfaces.

Emeka can quote that point, then propose MCP Apps for the catalog, since it was designed to unify the Apps SDK and MCP-UI approaches in one open standard. His engineers should build from the current MCP specification, as SEP-1865 is historical.